A medical-scheduling software team wrote a code-review skill and wants a weekly count of how often it gets used in Claude Code. The developer searches exported transcripts for a special message type that labels skills and finds nothing.

No such label exists in a local session transcript from the Compliance API (Claude Enterprise organizations only). Skill content shows up when the client sends it as message content, and it is not distinguished from other user text. Project instruction files such as `CLAUDE.md` are present too, as ordinary user-role content. A count would have to match on the skill's own wording, and it can only find skills that were sent that way.

Three other things cannot be recovered from `GET /v1/compliance/apps/sessions/local/{session_id}/messages` at all: thinking blocks are never included, and neither tool definitions nor MCP server configuration is part of the transcript.